**Our company reaches Claude through Microsoft Foundry, with a second deployment on Google Cloud. Is the SDK tool runner off the table for us?**

It's available on both. The tool runner, the SDK helper that handles the agentic tool-use loop, error wrapping and type safety, is supported on these platforms:

- Claude API
- Amazon Bedrock
- Amazon Bedrock (bedrock-runtime)
- Claude Platform on AWS
- Claude Models on Google Cloud (Anthropic managed)
- Claude Models on Google Cloud (Google managed)
- Microsoft Foundry

For your Google Cloud deployment, it makes no difference to availability whether it is Anthropic managed or Google managed, since both are listed. The status is beta on every one of these platforms, including the Claude API itself.